**Q: We've got a lot of business systems already. How do our people, or the agents they build, get hooked into them through Runlayer? And how big is the selection?**

That is the job of Runlayer's Skills and Connectors feature. It gives both employees and agents approved access to a catalog of skills and more than 200 MCPs (the listing writes it as "200+ MCPs"). The stated purpose is to let people and agents take on real work inside the business systems they already use. The access is described as approved, which matches Runlayer's role as an AI security and enablement platform. Runlayer is powered by Claude and is listed in the Claude Marketplace.